`ip_allowlist_version_mismatch` is an HTTP status 409 error from Replace IP Allowlist, the POST `/v1/organizations/ip_allowlist` endpoint of the Claude API's beta IP Allowlist API. It tells the caller that the organization's IP allowlist has changed since `ip_ranges_version` was read, so nothing was saved. The documented fix is to read the list again. GET `/v1/organizations/ip_allowlist` is the endpoint that retrieves the list.